**Q: Average cost per API call is already on our dashboard. Good enough as the "before" number for optimizing Claude API spend?**

No, because the baseline is cost per task. When you build it from your application's logged `usage` objects, group them by the task they belong to and total each group. A task that takes six requests counts as one unit carrying all six requests' tokens.

Per-request averages hide the effects that matter. A pricier model can be the cheaper option if it finishes in fewer turns, and a cheaper model that fails still bills its tokens and then the retry. Within each task, price regular input, cache writes, cache reads and output at their own rates from the pricing page.